**Worked example: an attacker against an agent's output controls**

This hypothetical scenario applies Anthropic's "Zero Trust for AI agents" guide to an agent that an attacker has managed to manipulate. The guide assumes this can happen: even well-secured agents can be steered into outputs that could expose credentials, reveal confidential information, or enable social engineering attacks. Output filtering exists to prevent such leaks and harmful content.

**Attempt 1: print a credential.** A Foundation-tier filter scans outputs for patterns matching PII, credentials and sensitive business data. When it detects the credential, it blocks or redacts it and logs the filtering event.

**Attempt 2: encode the credential first.** The Enterprise tier is aimed at this case. Semantic analysis examines the meaning of an output before delivery rather than just matching patterns, in order to detect attempts to encode sensitive data. It also identifies outputs that might enable social engineering.

**Attempt 3: trigger an action with significant consequences.** The Advanced tier requires human review before such an action executes. The reviewer is shown a clear description of the intended action, and the approval decision is logged for audit. The guide considers this review valuable at any tier and absolutely necessary for high-risk actions.

**Attempt 4: change the configuration.** Attackers who cannot manipulate inputs directly target agent configurations instead, the guide warns. File system access would let this attacker edit configuration files to disable security controls, grant excessive permissions, or alter the agent's instructions. Integrity protections detect and prevent unauthorized changes, and recovery capabilities restore a known-good state if the attack succeeds.